# Troubleshooting: was my Claude Tag session deleted?

This entry covers the Compliance API's beta endpoint for deleting a Claude Tag session, the stored record of Claude's work in a Slack thread, channel or direct message. It is available on the Enterprise plan with the Compliance API enabled. The request looks like this, with a Compliance Access Key in `ANTHROPIC_COMPLIANCE_ACCESS_KEY`:

```bash
curl --request DELETE "https://api.anthropic.com/v1/compliance/apps/sessions/remote/cse_01SdWvXyZaBcDeFgHjKmNp9Q" \
  --header "anthropic-version: 2026-10-21" \
  --header "x-api-key: $ANTHROPIC_COMPLIANCE_ACCESS_KEY"
```

**The response was `200`.** The session is deleted, and there is no way to reverse that.

**The response was `404`.** Nothing was deleted, and the session may well still exist. Confirm that the session ID is right and that your key covers the organization the session belongs to.

**The response was `409` with the error code `remote_session_not_deletable`.** The API doesn't delete that session and left it unchanged. One case is a session that isn't a Claude Tag session. If the session was still starting when you called, try again later. If your organization has HIPAA readiness enabled, switch to a key that is restricted to that organization.

**The response was `503`.** The outcome is uncertain, because the session might not be deleted. Look at the `x-should-retry` header in the response, and repeat the request when its value is `true`.

**The audit log shows no entry for the deletion.** Your organization's audit log, which you read through the Compliance API, can show an API deletion as a `ccr_session_deleted` activity. A missing activity doesn't mean that the deletion failed, since the session can have been deleted without one. The `200` response to the delete request is what confirms it.